Reviewing code for security at every stage of development is a use case on Anthropic's cybersecurity page, and it has two layers. While writing, Claude inspects its own edits and repairs problems within that session. At the pull request stage, specialized agents compare the changes against the codebase and leave verified findings inline, and the team's review gates are not blocked. Anthropic offers this through Code Review in Claude Code and Security guidance in Claude Code.